# Worked Example: One Task Through TaskCreate, TaskUpdate and TaskGet

This example traces a task through three built-in tools of the Claude Agent SDK for Python. The Task tools are available by default only on Claude Opus 4.7, Claude Sonnet 4.6, Claude Haiku 4.5, and earlier models (Claude Code v2.1.268 and later); other models need an opt-in. IDs such as `"<deploy-id>"` below are placeholders.

**Step 1: create.** `TaskCreate` requires `subject`, a short title, and `description`, the detailed body. The optional `activeForm` is a present-tense label displayed while the task is in progress, and the optional `metadata` dict carries arbitrary caller data.

```python
{
    "subject": "Deploy the API",
    "description": "Build the image and roll it out to staging",
    "activeForm": "Deploying the API",
}
```

The result is a `task` object with the assigned `id`, the `subject`, and optionally the `description` that Claude Code saved.

**Step 2: patch.** `TaskUpdate` needs only `taskId`. Everything else is optional: `status`, `subject`, `description`, `activeForm`, `addBlocks`, `addBlockedBy`, `owner`, and `metadata`. To record that deployment waits on a test task:

```python
{"taskId": "<deploy-id>", "addBlockedBy": ["<tests-id>"]}
```

`addBlockedBy` lists tasks that now block this one. `addBlocks` points the other way and lists tasks this one now blocks.

The reply holds a boolean `success`, the `taskId`, `updatedFields` (names of the fields that changed), an `error` string or None, and `statusChange`, which is either None or a dict with `from` and `to` strings.

**Step 3: read back.** `TaskGet` takes `{"taskId": "<deploy-id>"}` and returns a `task` with `id`, `subject`, `description`, `status`, `blocks`, and `blockedBy`. If no task has that ID, `task` is `None`.